**Q: What's the HIPAA status of programmatic tool calling on Claude Platform?**

Not eligible. Programmatic tool calling is the Messages API feature that lets Claude call your tools from code running in a code execution container, and it has no HIPAA eligibility. That status covers requests to `/v1/messages` that use the `code_execution` tool.

HIPAA is one of two data handling items listed for the feature, and the other has the same answer: programmatic tool calling isn't eligible for zero data retention either. For zero data retention, the stated reason is that the feature is built on code execution containers, whose data is retained for as long as 30 days.